"Value Bridge" is the name that the Common Room plugin's compose-outreach skill gives to the part of an outreach email that follows the opening. It runs 1-2 sentences, should be concrete, and connects the prospect's signal (the activity that the opening acknowledged) to something the sender can help with. After it comes the ask, which is a single, specific, low-friction next step. The example email in the skill's formats guide closes with the ask "15 minutes this week?"